# Case study: choosing tools for a research assistant

A team is building a research assistant on the Claude API. It must search the web, read pages and analyze data in code, and the team prefers not to run a sandbox.

**Execution.** Anthropic provides server tools, which run on its infrastructure, and client tools, for which it supplies the schema while the application does the executing. Web search, web fetch and code execution are all server tools, so they match the preference. None of them needs a beta header. They are listed in the request's `tools` array next to the team's own user-defined tools.

**Search.** The available types are `web_search_20250305`, `web_search_20260209` and `web_search_20260318`. These versions are capability-keyed: all remain current, and the choice follows the feature needed. Dynamic content filtering arrived in `web_search_20260209`, and response-inclusion control in `web_search_20260318`. Filtering is what the team wants, so it selects `web_search_20260209`.

**Fetch.** Four types exist. After `web_fetch_20250910`, `web_fetch_20260209` added dynamic content filtering, `web_fetch_20260309` added an option to bypass the cache, and `web_fetch_20260318` added response-inclusion control. The cache-bypass option leads the team to `web_fetch_20260309`.

**Code.** The legacy `code_execution_20250522` is ruled out because it supports Python only and the analysis needs file operations, which `code_execution_20250825` added along with Bash. The team also wants programmatic tool calling from within the sandbox, the addition in `code_execution_20260120`, and picks that version. The newest, `code_execution_20260521`, states the per-cell time limit in its tool description.

The remaining header-free server tool, tool search (`tool_search_tool_regex_20251119` or `tool_search_tool_bm25_20251119`), isn't needed yet. The last step is verifying that the target model supports each chosen version.